**I cloned anthropics/skills from GitHub and opened spec/agent-skills-spec.md to read the rules for Agent Skills. Shouldn't the full spec be in that file?**

It isn't kept there anymore. In Anthropic's anthropics/skills repository, `spec/agent-skills-spec.md` is now just a pointer, and its whole content is a heading and one line:

```markdown
# Agent Skills Spec

The spec is now located at <https://agentskills.io/specification>
```

To read the Agent Skills specification, go to https://agentskills.io/specification. The repository's README draws the same line: anthropics/skills holds Anthropic's implementation of skills for Claude, and it directs readers to agentskills.io for information about the Agent Skills standard. Skills here means folders of instructions, scripts and resources that Claude loads dynamically to improve its performance on specialized tasks.